Priya, a solo developer building a booking site, spends her afternoons the same way. She asks her coding assistant for a feature, then works through her own mental list of checks and sends back corrections. She wants that time for other work.

Delba de Oliveira's Claude Code article "Building verification loops in Claude Code with skills", dated July 22, 2026, addressed this problem. It explained how to encode the manual checks a developer already does as skills, which are markdown files of instructions kept in a project. Claude then closes its own feedback loop, checking and attempting to fix its work, and the developer can work on something else while it iterates. The article also covered the most common types of verification loops and showed what Anthropic uses internally. Priya's first step, by its advice, is to write down everything she finds herself doing every time.